Priya, an engineering lead, is bringing a new teammate onto a project hosted on Cloudflare. The newcomer wants a picture of the code they will be maintaining and asks to look at some of the stored records, and Priya would like to show both while working in Claude.

The Cloudflare connector for Claude includes interactive apps for these two needs. The interactive apps draw a diagram of a user's Worker, Workers being one of the Cloudflare resource types that the connector can manage. They also let the user query their D1 databases, D1 being the Cloudflare database resource on the same list. Priya can have her Worker diagrammed for the walkthrough and then query the project's D1 database to pull up the records. The connector is added through "Add to Claude" on its Claude marketplace listing.